**My nightly report job calls Claude without streaming. I figured I could set `display: "titles"` and log the list of titles from the final response. Will that work?**

It won't. Thinking titles, the short beta status lines on the Claude Messages API that describe what Claude is working on, are delivered only on streamed requests. When a request can't get titles, and a non-streaming call is one such case, the API handles `"titles"` as though you had sent `"omitted"`. Your job would have no titles to log.

To receive them, stream the request, set `thinking.display` to `"titles"`, and send the `thinking-display-titles-2026-12-01` beta. In the Anthropic Python SDK, that means calling `client.beta.messages.stream(...)` and reading the events as they arrive.